**Do I need a separate workspace for EFS traffic on Google Cloud?**

*I remember that a workspace is what keeps Enterprise Frontier Safeguards traffic apart from everything else. Same deal on Google?*

That is how it works on Claude Platform, where a workspace separates Enterprise Frontier Safeguards (EFS) traffic from other traffic. On Claude Models on Google Cloud (Google managed), the Google Cloud project does the separating. EFS is in beta, which Google Cloud calls Preview.

In practice, dedicate one project to end customers with EFS. On the models that EFS covers, that project refuses requests without an active user profile, so your own traffic and end customers without EFS belong in other projects. A workspace ID still shows up in onboarding: you pass your default workspace's ID when creating a user profile.